A finance director worries that a language model reviewing suspicious claims might inflate the dollar totals she reports upward. The fraud-detection skill in Anthropic's Claude for Healthcare plugin limits what its model-driven review stage, Adjudicate, is allowed to do. Adjudicate may dismiss a finding or downgrade it. It may never add a finding or change a dollar amount.

A dollar audit backs this up. The skill's README writes it as "$-audit: post-adjudication exposure ≤ tier-1 floor, always". The floor comes from the first stage, Detect, where 22 deterministic detectors run with zero model calls, so exposure after adjudication can equal that figure or fall below it, never exceed it.

The director can compare stages herself, because each run keeps the snapshots `referrals.json`, `adjudicated.json` and `synthesized.json` as an audit trail.